**Explicit SigV4 keys on an `anthropicAws` upstream**

`auth.aws_access_key_id` and `auth.aws_secret_access_key` set explicit SigV4 credentials on a Claude apps gateway `anthropicAws` upstream, the provider for Claude Platform on AWS (Claude Code v2.1.198 or later). They work as a pair: setting one without the other fails at boot. `auth.aws_session_token` is accepted alongside them. An API key in `auth.api_key` takes precedence if it is also present.

```yaml
auth:
  aws_access_key_id: ${AWS_ACCESS_KEY_ID}
  aws_secret_access_key: ${AWS_SECRET_ACCESS_KEY}
```